# Specification: per-request token metrics for a cached Claude workload

**Scope.** This specification covers metrics for a Python service that calls the Claude Messages API without streaming, using prompt caching and thinking. The cache breakpoint is the block that marks the end of the cacheable prefix.

**Raw metrics.** Record three fields from `usage`, each describing a position in the request:

- Reads: `cache_read_input_tokens`, the tokens before the breakpoint that were already cached.
- Writes: `cache_creation_input_tokens`, the tokens before the breakpoint that are being cached on this call.
- Tail: `input_tokens`, the tokens after the last breakpoint, which are ineligible for the cache.

**Derived metric.** Prompt size is the sum of all three:

```python
def total_input_tokens(response):
    usage = response.usage
    return (
        usage.cache_read_input_tokens
        + usage.cache_creation_input_tokens
        + usage.input_tokens
    )
```

**Naming rule.** No chart may label `input_tokens` as "prompt size". The field omits cached reads and writes, so the label would understate the input.

**Retention of the split.** Store the raw values along with the sum. Effective caching typically leaves the tail much smaller than the total, and the breakdown matters for understanding costs and rate limits. Cost reports must price reads per model, because the price of a cache read differs by model.

**Thinking.** Budgets must allow for thinking blocks that the service passes back with tool results. They cannot be marked with `cache_control`, but they are cached along with the rest of the request content, whether or not explicit markers are present. When read from cache, they count as input tokens.